Before picking a web search version for Claude on a Microsoft deployment, check who hosts it. If Azure is the host, the choice is already made: Messages API requests can use only `web_search_20250305`, the basic version, and dynamic filtering, which arrives with `web_search_20260209`, is unavailable. If Anthropic is the host, Messages API support is shown for all models with no note limiting it to the basic version. These two cases are named Microsoft Foundry (hosted on Azure) and Microsoft Foundry (hosted on Anthropic).